**I keep hearing that I should use "RAG" with the Claude API, but what are the actual steps from my document to an answer?**

Retrieval-augmented generation (RAG), as taught in Claude Academy's "Building with the Claude API" course, runs in six steps:

1. Chunk the source text into manageable pieces.
2. Generate an embedding, a list of numbers, for each chunk.
3. Store those embeddings in a vector database.
4. Embed the user's query when it arrives.
5. Find the stored embeddings most similar to the query embedding.
6. Build a final prompt from the question and the most relevant chunk, and send it to Claude.

Claude then generates its response using the retrieved text as context.